One counter produces `search_result_index` for an entire Claude Messages API request. The field, found in each `search_result_location` citation, gives the 0-based position of the cited `search_result` block among all such blocks, in the order they appear across messages and tool results. Origin plays no part, and there is no separate numbering for tool output. In a conversation where the first user message carries one pre-fetched result and a tool later returns another, the pre-fetched one is `search_result_index: 0` and the tool-returned one is `search_result_index: 1`.